**Q: Every click from my Claude computer use agent is shifted the same way. What causes that?**

Anthropic's May 13, 2026 guide "Best practices for computer and browser use with Claude" (Claude 4.6 family and Opus 4.7) lists three likely causes. Your `display_width_px` / `display_height_px` values may not match the image sent, the screenshot may exceed API limits and be silently downscaled, or the image may precede the text in the content array.

The suggested fixes are to set the display dimensions to exactly match the resized screenshot rather than the native resolution, to put the text instruction first, and to pre-downscale to 1280x720 or use `compute_max_api_fit`, which finds the largest resolution within the limits:

```python
import math

# 1568 for 4.6 family, 2576 for Opus 4.7
MAX_LONG_EDGE = 1568

# 1.15MP for 4.6 family, 3.75MP for Opus 4.7
MAX_PIXELS = 1_150_000

def compute_max_api_fit(native_w: int, native_h: int) -> tuple[int, int]:
    """Compute the largest resolution that fits API limits while preserving aspect ratio."""
    aspect = native_w / native_h
    h_from_pixels = math.sqrt(MAX_PIXELS / aspect)
    w_from_pixels = h_from_pixels * aspect

    if native_w >= native_h:
        w = min(w_from_pixels, MAX_LONG_EDGE)
        h = w / aspect
    else:
        h = min(h_from_pixels, MAX_LONG_EDGE)
        w = h * aspect

    w = min(w, native_w)
    h = min(h, native_h)
    return int(w), int(h)
```